**Q: Yesterday a plugin sat at the top of `/plugin` in Claude Code with "suggested for this directory" next to it. Today it's back in the middle of the list. Bug?**

That's intended. In the `/plugin` Discover tab, a plugin whose `relevance` signals match your session is pinned above the other results. Signals are patterns, such as a working directory or a command name, that the marketplace defines for the plugin. The annotation names the signal that matched, for example `suggested for this directory` or `suggested for terraform commands`.

The pin shows only the first time you open the tab while the plugin's signals match. Claude Code records that in `~/.claude.json`, and every later time you open `/plugin` on that machine the plugin appears in normal order.